The closure of standalone Claude Design at claude.ai/design led Claude Code to drop three commands in v2.1.349. From that version on, publishing a React design system with `/design-sync` does not depend on any of them. The three that were dropped are `/design-login`, `/design consent`, and `/design revoke`. Anyone still on an older release may see `/design-sync` ask for `/design-login`, and running that command is the right response there.